`<feedback>` tags hold the agent's critique of the tools in the Claude Cookbook "Tool evaluation" notebook (September 10, 2025, Python, `claude-sonnet-4-6`). The system prompt asks the agent to comment on four areas: whether tool names are clear and descriptive, whether input parameters are well documented with required and optional ones distinguishable, whether descriptions accurately say what each tool does, and whether any tool failed to execute or returned too many tokens. Suggestions must be specific and actionable, naming areas for improvement and explaining why each change would help.